The HR or people-ops agent is a suggested project for the Freeform breakout in Anthropic's agent-sdk-workshop, the exercise where participants pick their own components and write their own system prompt. It draws on three parts of the workshop's component library, each with a separate role: `knowledge` handles policy docs, `schedule` handles interview coordination, and `memory` holds candidate history.